**Q: I finished the guided demo in the Agent SDK workshop. Are the breakouts just more of the same with different scenarios?**

No, the format changes. The guided demo (`01-guided-demo`) in Anthropic's Agent SDK workshop is a tour: you flip a switch and watch what happens. The breakouts (`02-breakouts`) work more like Lego assembly. You receive a box of pre-built components, meaning tools and sub-agents, and you put together your own agent by choosing which pieces to combine and how to instruct the result.

So the decisions move to you. To feel that shift on familiar ground, try the `00-warmup/` breakout, which reuses the briefing task from the demo.